**I reuse one memory store across several kinds of Claude Managed Agents sessions, and I'd like to tell the agent something different about it each time. Do I have to keep rewriting the store's description?**

There is a field for exactly that. The `memory_store` entry in a session's `resources[]` accepts an optional `instructions` string with session-specific guidance for that store. It adds to the store's `name` and `description`, so those can stay as they are. The limit is 4,096 characters. In Python:

```python
session = client.beta.sessions.create(
    agent=agent.id,
    environment_id=environment.id,
    resources=[
        {
            "type": "memory_store",
            "memory_store_id": store.id,
            "instructions": "User preferences and project context. Check before starting any task.",
        }
    ],
)
```

Memory stores are in public beta, and they attach only at session creation, so supply `instructions` then.